A community leader learns that an aid organization is trying out software to sort complaints, and he asks who would be answerable if a neighbor's concern were judged wrongly. At Prosper Global, a person is. In the test process for CARM, its Community Accountability Reporting Mechanism, a staff member checks Claude's output against the original report and confirms or adjusts the severity grade. "Claude never makes the final call," said Nayid Orozco, AI Solutions and Delivery Manager, describing CARM. He said Claude speeds up translation, tagging, and a first-pass grade, "but a trained staff member always reviews the output and owns the decision." His reason was trust: "Communities can trust the process because accountability still rests with a person, not a model."